**Who decides which Claude plugins an organization uses**

An organization may want to decide which plugins its members can add to Claude, roll out certain plugins to everyone, or make its own plugins available. A plugin here means a package of skills, MCP connectors, commands, and agents installed as one unit. On Claude Team and Enterprise plans, these three actions are available to people with the Owner role.